Claude Design and Claude Slides are two drafting products in beta, and Enterprise admins choose when to turn them on. Claude Design takes a person's description and builds a first draft of a one-pager or prototype on the firm's design system. Claude Slides drafts a presentation deck from notes, reports, or earlier work in a conversation. Anthropic's guide "The AI investment firm" notes that drafts from either can be exported to PowerPoint or PDF.